`organization_id` is an optional query parameter of List Plugin Marketplaces (`GET /v1/organizations/plugin_marketplaces`, Plugins API, Claude Enterprise only). With a `read:org_audit` or `read:compliance_org_data` key created for all of a parent organization's linked organizations, it selects a child organization of that parent to read in place of the organization where the key was created. The value is the child's UUID or its `org_`-prefixed ID. Any other format returns a 400. A 404 comes back when the organization isn't a child of the key's parent or when the Plugins API is not available there.